**When Claude seems unaware of a connected gateway in Claude Tag**

Claude knows that a gateway exists when the gateway's address is named in the scope's custom instructions. So if Claude in a channel doesn't use a gateway that an admin connected in Claude Tag, look at those instructions for the address. Verify too that the connection applies to that channel, a check that holds equally for AWS roles, Google Cloud identities, and authorization servers. Neither point is a federation problem, and both should be confirmed before deeper troubleshooting of Claude Tag's **Federated agent access**.